**Our list of the target's contracts keeps changing after close. Do I have to redo the whole integration setup every time?**

No. In Anthropic's claude-for-legal repository, the corporate-legal plugin's integration-management skill, a post-closing M&A tracker, handles contracts in its own mode. Mode 2, Contract Assignment, is the dedicated initialization for contract assignment work:

```
/corporate-legal:integration-management --contracts [--deal [code]]
```

It is deliberately kept apart from the main `--init` run, which builds the phased workplan and consent tracker. Because the two are separate, you can run `--contracts` independently and run it again whenever the contract list changes. The optional `--deal` flag takes the deal code.